Two patterns describe when Claude reasons during a turn that uses tools. In the first, thinking happens a single time, as the turn begins, and the later calls and the answer follow with no new thinking. In the second, every returned tool result gives Claude another opportunity to think. The difference between them is interleaved thinking: the single-pass pattern is what happens in its absence, and the repeated pattern is what it makes possible.